A batch script may want only Claude's finished reply yet set `max_tokens` so large that the Anthropic SDK requires streaming to avoid HTTP timeouts. The script need not handle Messages API events itself. It can let the SDK stream internally and hand back the complete `Message`. That object is identical to the result of the ordinary create call: `$client->messages->create()` in PHP, `client.Messages.Create()` in C#, `client.messages().create()` in Rust and Java, `client.Messages.New()` in Go, and `client.messages.create()` otherwise.